After removing a timestamp from the system prompt of a recipe-planning assistant, a developer wants proof that the repeated prefix is now being reused. Cache diagnostics on Claude's Messages API gives a clear healthy pattern to look for. He includes the `diagnostics` object on every request, and on the follow-up turn he sets `previous_message_id` to the `id` of the response before it. The API compares the two requests and reports the first place where they diverged.

If the response comes back with `diagnostics` equal to `null` and a high `usage.cache_read_input_tokens`, the prompt cache hit. The `null` indicates that nothing diverged before the last cache breakpoint, and the token count confirms that cached input was read. This reading requires a real `previous_message_id`, because a first turn that passes `null` always returns `diagnostics: null`.